**I work in a regulated lab and I'm new to all this. I had assumed Anthropic's advice on adopting AI in life sciences was something it worked out alone, without input from companies in the field. Is that right?**

No, Anthropic describes it differently. In "The Enterprise AI Transformation Guide for Life Sciences," the company says it developed its approach to bringing AI to life sciences organizations while "working alongside our customers." Anthropic calls the approach "proven," which is its own characterization, and says that it is "built for the realities of regulated science." By Anthropic's account, then, the method came out of work with customers and was designed with regulated scientific settings in mind. The guide is listed as a 35 min read.